**Why the Kotlin MCP client forwards only text from a tool**

Blocks produced by a Model Context Protocol (MCP) tool are not shaped like Anthropic content blocks, so any non-text block needs conversion before it goes to Claude. The example Kotlin client (protocol version 2025-11-25) skips that work and passes along text alone. A tool's output arrives as a list of block types, which makes a type filter necessary ahead of `.text`. The filter is `filterIsInstance<TextContent>()`, applied to the `content` of the `CallToolResult` that `callTool` returns.

```kotlin
ToolResultBlockParam.builder()
    .toolUseId(toolUse.id())
    .content(result.content.filterIsInstance<TextContent>().joinToString("\n") { it.text })
    .build()
```